Three analysts start on Monday at an insurance company, and the IT administrator, Dele, needs to see who is already in the analytics workspace of the company's Claude API organization and then add the newcomers.

The Claude API's beta organization endpoints use one path for both tasks, and the HTTP method decides which one runs. List Workspace Members is a `GET`, and Create Workspace Member is a `POST`:

```
GET  /v1/organizations/workspaces/{workspace_id}/members
POST /v1/organizations/workspaces/{workspace_id}/members
```

Dele fills in `{workspace_id}` with the analytics workspace's ID, runs the `GET` to check the current members, and then uses the `POST` to create the new ones. Neither path includes a user ID. Operations on a single existing member use a longer path that ends in `/members/{user_id}`.